Before a colleague connects a new service to Claude, Aiko, an IT administrator at a design studio, likes to see every action it offers. This time the request concerns Geekbot, an assistant for Slack and Microsoft Teams that automates standups (short regular team updates), polls and surveys.

Geekbot's Claude marketplace listing answers her question by naming 17 tools, meaning the individual actions available through the connection:

```
create_out_of_office
create_poll
create_standup
delete_out_of_office
delete_report
edit_out_of_office
edit_report
get_current_user
get_poll_participation
get_poll_results
get_standup_participation
list_out_of_office
list_polls
list_reports
list_standups
list_team_members
post_report
```

Aiko can see that the names begin with create, delete, edit, get, list or post. The two delete tools are `delete_out_of_office` and `delete_report`, and the two edit tools are `edit_out_of_office` and `edit_report`. The listing adds that the feature requires a Geekbot paid plan.